Ingrid supports a small group of Mac-using researchers who have all signed in with the gcloud CLI. She wants the shortest possible program that hands their Google token to the desktop Claude app.

Claude Desktop on 3P (19.9903.0 or later) can reach Claude Models on Google Cloud (Anthropic managed), the Anthropic-operated Claude API billed through Google Cloud, with a helper script: an executable on each device that prints a Google access token. On macOS or Linux, two lines do the job for a user who has already run `gcloud auth application-default login`:

```bash
#!/bin/bash
exec gcloud auth application-default print-access-token
```

Before installing it, Ingrid asks whether anyone runs Code sessions over SSH. The token this script prints carries all of the user's Google Cloud permissions, so it shouldn't be used where users run Code sessions over SSH.